**Questions about changed behavior after updating Claude Code (2.1.84 to 2.1.86)**

*Why is `#123` no longer a link?*
Claude Code 2.1.84 stopped auto-linking bare issue and pull request numbers. A reference becomes clickable only in the full form `owner/repo#123`.

*Where did `/voice` go?*
Since 2.1.84, slash commands that the current authentication setup cannot use are hidden instead of shown. `/voice`, `/mobile`, `/chrome` and `/upgrade` are among the commands affected.

*Why are tool parameters missing from telemetry?*
As of 2.1.85, OpenTelemetry tool_result events include `tool_parameters` only if `OTEL_LOG_TOOL_DETAILS=1` is set.

*Why does a session suggest `/clear` after a long break?*
That is the idle-return prompt from 2.1.84. It appears for users returning after 75+ minutes and is meant to cut unnecessary token re-caching on stale sessions.

*What is the notification about a background task?*
When a background bash task seems stuck waiting on an interactive prompt, Claude Code 2.1.84 and later surface a notification after roughly 45 seconds.

*Can the wait on an idle response stream be changed?*
Yes. The streaming idle watchdog has a default threshold of 90 seconds, and 2.1.84 added the `CLAUDE_STREAM_IDLE_TIMEOUT_MS` environment variable to configure it.

*Why does Grep skip `.jj` and `.sl` folders?*
Those directories hold metadata for the Jujutsu and Sapling version control systems. Release 2.1.86 added both to the VCS directory exclusion lists, so neither Grep nor file autocomplete descends into them.